An overly long prompt sent to Claude through Claude for Foundation Models (beta, Swift) usually produces an error of the package's non-public API error type, which needs a general `catch`. The narrower cases, HTTP 413 for exceeding the request size limit and invalid requests with `context` in the message, are the ones mapped to Apple's `LanguageModelError.contextSizeExceeded`.